# Review notes on a Claude Tag network plan

A proposed rollout of Claude Tag, running in an Anthropic-hosted environment on the Enterprise plan, made three claims. Each needs correcting.

> "Our Google Cloud project uses VPC Service Controls. We'll create an IP-based access level with Anthropic's addresses so the BigQuery connection works."

An IP-based access level doesn't let Claude's requests into a project under VPC Service Controls. This holds for requests made through a BigQuery connection and for those made through a Google Cloud identity. Replace this step with ingress rules for whichever of the two you use.

> "The network team will handle allowed websites when they update the internal API's allowlist."

These are two settings with different owners, guarding opposite sides of one boundary. The network team edits the IP allowlist on the internal API, which determines the networks permitted to reach it. Allowed websites lives on the connection in Claude, where the administrator lists the hosts that the credential may be sent to. Assign the two tasks separately.

> "Our Claude organization already has an IP allowlist and tenant restrictions, so Slack messages to Claude fall under them."

The Enterprise plan does provide both controls for the Claude organization, but messages that people send Claude in Slack are outside their coverage. Remove this claim from the plan. Also note that the organization's IP allowlist is separate from the allowlist on the internal API discussed above.